reg-change-monitor is the scheduled agent in regulatory-legal, a plugin in Anthropic's claude-for-legal repository. Unlike the plugin's interactive skills, which run when the user invokes them, it runs on a schedule. It watches regulatory feeds, filters them by the materiality threshold learned at cold-start (the plugin's first-run interview), flags changes against the policy library and posts a digest. Its default cadence is weekly, or daily if the regulatory environment is active.